**One person, two groups, two different caps**

*An engineer of ours sits in both Engineering and Research on Claude Enterprise, and each group has its own spend limit. I assumed the stricter one always wins. Is that right?*

Not necessarily, because it's a setting you control. When a member belongs to more than one group with a spend limit, the Multi-group spend limit setting decides which limit applies. To change it, find "Member limit from groups" in the Spending defaults section and pick "Higher group limit" or "Lower group limit" from the dropdown.

The stricter cap governs your engineer only if "Lower group limit" is selected. If the engineer has an individual spend limit, that one applies regardless of group membership, whichever option you chose.